**`schema_enforcement_failed` after a resend: compare prompt and schema**

`schema_enforcement_failed` is the Claude API stop reason, on models later than Claude 5.5, for a structured outputs response that doesn't match its schema. The first occurrence calls for discarding the response and sending the request again. If the resent request stops the same way, the next step is an inspection: read the prompt alongside the schema and confirm that both ask for the same keys and the same values.